**`HTTPS_PROXY`, `HTTP_PROXY` and `NO_PROXY` in the MCP Inspector CLI**

`HTTPS_PROXY` and `HTTP_PROXY`, along with their lowercase forms, select the proxy that the MCP Inspector CLI uses for connections to remote HTTP/SSE servers. `NO_PROXY` exempts hosts from proxying. These are the conventional proxy environment variables, and the CLI honors them directly. The command below lists a remote server's tools through a proxy:

```bash
HTTPS_PROXY=http://proxy.example.com:8080 mcp-inspector --cli https://api.example.com/mcp --transport http --method tools/list
```